**Q: I'm our Blackbaud marketplace admin and I've been asked to get things ready so staff can use Claude with Raiser's Edge NXT. What do I do on my end?**

Your part of setting up the Blackbaud connector for Claude takes place in the Blackbaud Marketplace and has three steps:

1. Go to the Claude for Blackbaud app in the Blackbaud Marketplace.
2. Connect to your Blackbaud environment.
3. Approve the scopes for access to constituent and event data.

"Constituent" data here means donor records. Organization owners and individual users have their own setup steps in Claude's connectors directory, separate from the ones you carry out as a marketplace admin.